`replacesBuiltinTools.WebFetch` is a string inside a `managedMcpServers` entry in Claude Desktop on 3P. It holds the name of the MCP server's tool that returns a page as text, and Claude's web fetch then gets pages through that tool. The tool receives the page's URL in an argument named `url`. Leaving the field unset keeps Claude Desktop's own fetch. Here `fetch_page` is an example tool name:

```json
"replacesBuiltinTools": {
  "WebFetch": "fetch_page"
}
```